Imagine a nightly job that hands a task to Claude Managed Agents (beta). Thirty nights mean thirty sessions but only one agent. The agent, a persisted config, is created before the first night and its ID is saved, and each night's run reads that ID and starts a session with it. This pattern is required: every session must reference a pre-created `/v1/agents` object, a rule summed up as Agent (once), then Session (every run).